**Q: Need token usage and spend over a date range, split by dimension. Which Claude API endpoints?**

Use a pair of analytics endpoints from the Claude API beta reference, one for tokens and one for cost:

```
GET /v1/organizations/analytics/usage
GET /v1/organizations/analytics/cost
```

Get Token Usage By Dimension is the `usage` path. It returns token usage across a date range, broken out by dimension. Get Cost By Dimension is the `cost` path, and it returns cost in USD across a date range, also broken out by dimension. Neither carries the [Legacy] label that appears on the similarly named `usage_report` and `cost_report` endpoints under the same `/v1/organizations/analytics/` prefix.